**Routing an MCP tunnel to an address outside RFC 1918 space**

An OAuth authorization server whose address falls outside the RFC 1918 private ranges is not covered by the MCP tunnel proxy's defaults in Claude Enterprise. To admit it, pick the smallest range containing the address and allow that. Doing so overrides the default ranges instead of extending them, which means the ranges of your other tunneled servers must be listed too, even if they are private. The setting that holds this list is `upstream.allowed_ips`, under `gateway.config` in chart values or in `config/mcp-proxy.yaml` on Docker Compose.